A drafted response sitting in an escalation's thread has not been delivered to the customer by Claude. Someone on the support team still needs to review the text and send it out using the team's own support tool. That is how Claude Tag divides the work when it triages escalations: writing the customer reply is within its job, and sending the reply is not.